# How to Raise a Concern About Your Personal Data in a Claude Response

These steps follow Anthropic's guidance for consumer products such as Claude Free, Pro and Max, and for Claude Code when it is used from an account on one of those plans.

**1. Confirm that this is the right kind of request.** The process deals with personal data that may be in the material Anthropic uses to develop and train its AI models, for example data obtained from public websites. If you use Claude and want to change your model improvement privacy settings, separate guidance covers that task.

**2. Decide whether to get in touch.** Anthropic applies techniques that can make it less likely for Claude to reproduce data from its training material. If you are nonetheless concerned that a Claude response included your personal data, you can contact Anthropic about it.

**3. Gather the details.** The more relevant information you provide, the better Anthropic can assess the request. Include items such as:

- your name and email address
- screenshots or details of the response that shows your personal data
- the prompt that was used
- the URLs that were referenced

**4. Expect an individual assessment.** Anthropic considers the specific circumstances of your request, and it does so in accordance with local legal requirements.

**5. Know where to go next.** Should you feel that Anthropic has not adequately addressed your request, you have the right to lodge a complaint with your local supervisory authority.